**Prompt caching and the growing conversation**

A turn in a chat application built on the Claude Messages API consists of one user message and Claude's reply to it. Every new request carries the entire conversation again: all the user's messages and all of Claude's replies so far. After ten turns, most of a request is text that Claude already read on an earlier turn. Prompt caching removes the need for Claude to read that text again from the start, which makes each turn faster and cheaper.

Caching is controlled by a marker called `cache_control`. The marker shows where the text to cache ends, and the API caches everything from the start of the request up to that point. A conversation creates a difficulty here, because the text worth caching is the whole history and the history lengthens with every turn. A marker placed by hand on one particular message stays where it was put. The next turn adds messages after it, and those newest messages aren't cached.

Automatic caching solves this problem. The developer passes `cache_control` to `messages.create()` at the top level, beside `model` and `messages`, so that it applies to the whole request. The API then places the marker at the end of each request, and the marker advances as the conversation grows. In a chat, the end of the request is the end of the user's newest message, so everything up to and including that message is cached. Each request reads the earlier turns from the cache and writes only the new ones.

One condition is easy to overlook. The API doesn't remember settings from earlier requests, so the `cache_control` field belongs in every request of the conversation, not only the first.